`ant beta:sessions connect` takes the ID of a Claude Managed Agents session in your workspace as its argument. With ant CLI 1.32.0 or later, the call looks like this:

```bash
ant beta:sessions connect sesn_011CZkZAtmR3yMPDzynEDxu7
```

The ID can be copied from any of three places: the response returned when the session was created, the output of `ant beta:sessions list`, or the Claude Console.